For a server with no authentication at all, both credential prompts on its card can be ignored when you add it to a Claude Managed Agents session through an MCP tunnel (Claude Platform, research preview). For a server that does authenticate callers, look at which prompt the Claude Console's Create session dialog box shows. One is **Connect**. The other means you add, under **Credential vaults**, a vault with a credential for the **Resolves to** URL, for example `https://wiki.abcd1234.tunnel.anthropic.com/mcp`. That second prompt reads **Needs vault**.